The support lead at a bicycle retailer, Daniel, wants Claude to answer questions from the company's repair manuals. A colleague proposes retraining a model on the manuals, and Daniel worries that it might get worse at everything else.

Prompt engineering, which means improving the instructions and context sent to the model, is the alternative to fine-tuning, which trains the model further. The evaluation log of the Claude Cookbook guide "Retrieval augmented generation" (July 2, 2024) records two advantages for it. First, prompt engineering preserves the model's general knowledge, whereas fine-tuning risks catastrophic forgetting, the loss of earlier knowledge. Second, it is more effective at helping the model understand and use external content such as retrieved documents.

Both points apply to Daniel's case. He can retrieve the relevant manual passages for each question, place them in the prompt and refine the instructions around them.